A ski resort's lift-pass support tool is written in Go, and its developer is defining a config struct for "the most one agent conversation may cost." Her first draft has a single float field called `MaxDollars`, set to 5.

The session budget in Claude Managed Agents (beta) expects a pair of values. A budget is an optional spending ceiling passed when the session is created, and its `max_list_cost` field (`MaxListCost` in Go and C#, `maxListCost` in Java and PHP) contains an `amount` and a `currency`, spelled `Amount` and `Currency` in Go and C#. The amount is a whole number of US cents written as a string, and `USD` is currently the only supported currency. Her $5 cap looks like this in the API's field names:

```json
{"type": "limit", "max_list_cost": {"amount": "500", "currency": "USD"}}
```

Her struct needs a string of cents and a currency code.